A Business Associate Agreement (BAA) with Anthropic is the prerequisite for HIPAA readiness. It also affects where Enterprise Frontier Safeguards (EFS, beta) can be used: having the BAA rules out EFS on two platforms other than Claude Platform on AWS. On Claude Platform on AWS itself, a BAA alone doesn't block EFS, although an organization that has HIPAA readiness turned on can't get EFS.